Starting a new app and shaping how it looks calls for tools that deal with the app itself and with its interface. For the app there are `create_app`, `check_app_name` and `create_branch`. For the interface there are `create_element`, `create_mobile_view`, `create_color_token`, `create_font_token` and `assign_style`. All eight belong to the tool list of the Bubble MCP, the beta connection that lets Claude build on the visual app builder Bubble.